**Why emoji fonts are avoided in Slack GIFs**

Unreliability across platforms is the stated reason for keeping emoji fonts out of an animated GIF made for Slack. A second warning accompanies it: Claude should not count on finding ready-made, pre-packaged graphics inside the skill it is working from. Both instructions appear under the label "Don't use" in slack-gif-creator, the skill for Slack-optimized animated GIFs in Anthropic's anthropics/skills GitHub repository.